Shortening of long MCP results happens on self-hosted Claude Managed Agents even to responses that fit inside the 8 MiB limit. An MCP (Model Context Protocol) server gives an agent tools, and a lengthy reply from one of those tools can be accepted without reaching the model whole. Being under 8 MiB means the response avoids the size refusal. It is no promise of a complete read, because the model might see just a portion.